The `ant beta:environments:work` command group in the `ant` CLI covers monitoring and control of the work queue of a Claude Managed Agents self-hosted environment. These are the command names:

```
ant beta:environments:work stats
ant beta:environments:work stop
```

`stats` inspects the queue and `stop` stops a work item. As control-plane commands, these beta commands use the API key rather than the environment key. Run them outside the worker host, where agent tool calls can't access that organization-scoped credential.